Telling a tenant problem from a database problem is a matter of reading the startup log when a self-hosted Claude Managed Agents server shows no risk detection. A database role without privileges on the new tables produces `lacks privileges` or `could not be checked`. A migration that has to run again produces `the database has not applied`. A setup for several tenants, or one rejecting calls with no workspace, produces `risk_detection.serve stays off`.